A florist plans six social posts and two customer emails for the month and asks what she will receive for each. The social-content-engine skill in Anthropic's small-business plugin separates them at Step 2, where the calendar gets a Path column tagging every row as Canva (social) or Text-only (no Canva). Its gotchas file traces her exact mix:

```
Step 6: Generates exactly 6 Canva designs. Email rows are not passed
        to any Canva endpoint.
Step 8: Drafts 6 social captions + 2 full emails (subject + preheader +
        body) as plain text.
Step 9: Stages 6 social posts. Surfaces 2 emails inline for the owner
        to copy into their email tool.
```

Email rows skip Canva because its email-template autofill produces placeholder graphics. The florist ends up with six staged posts and two complete emails to paste into her email tool.